Which value should an Anthropic federation rule expect as the audience of an Azure workload's token? With v2.0 Microsoft Entra tokens, the answer is a GUID: the client ID of the app registration your tenant created to represent the Claude API. Any difference between the rule and the token is an audience mismatch, one of the common reasons a Workload Identity Federation exchange fails. Decode a real token, take its `aud` claim character for character, and put it in the rule's `audience` field.